Backend developer Kwame wrote one export helper for all of his organization's admin data and annotated its input with a single page type. The type checker accepted most of his listings and rejected two of them.

The beta `list` methods he calls in the Anthropic Python SDK return two different page classes. Under `client.beta.organization`, API keys and invites return `SyncPage`:

```python
client.beta.organization.api_keys.list(**params)  # SyncPage[BetaAPIKey]
client.beta.organization.invites.list(**params)   # SyncPage[BetaOrganizationInvite]
```

`SyncPageCursor` is the return type for external keys, federation issuers, federation rules, federation rule workspaces and service accounts, and also for compliance review notices under `client.beta.compliance.review`. For example, `client.beta.organization.service_accounts.list(**params)` gives `SyncPageCursor[BetaServiceAccount]`. Kwame had annotated his helper with `SyncPageCursor` alone, so the API key and invite listings were the two that failed, and the annotation needs to cover `SyncPage` as well.